**The `message_delta` event and streamed Claude API refusals**

`message_delta` is the event that reports a refusal in a streamed Claude Messages API response. Its `delta` object carries both `stop_reason` and `stop_details`, the object with the refusal's `category` and `explanation`. The abridged `delta` for a refusal that maps to no named category looks like this:

```json
{
  "delta": {
    "stop_reason": "refusal",
    "stop_details": {"category": null, "explanation": null}
  }
}
```

Blocks streamed before that refusal are incomplete and should be discarded.